**Activation phase: use case selection**

Activation, the second phase of a Claude for nonprofits rollout, calls for selecting use cases strategically and in a particular order. Admins start with a horizontal productivity win, meaning a use of Claude that applies across the organization rather than to one department. Department-specific use cases are added after that first win.